An engineering director sees a screenshot of dozens of AI coders working at once and asks who could possibly supervise them all. At League, the healthcare software company, nobody watches them work. Engineers there run fifty agents at once on one problem through Swarm, League's own orchestration layer built on Claude Code. Each agent takes a real piece of the build, writes the code, runs the tests and opens a pull request. Jordan Christensen, League's SVP of Data and AI Engineering, explained in Anthropic's customer Q&A with League where the control sits: "Nobody is watching them work, and nobody needs to, because none of it ships until an engineer reviews it and signs off." The human check comes before shipping rather than during the work.